`ant profile activate` and `ant auth login --profile default` are the two ways back to a workspace credential after an `org:admin` login has made `admin` the active `ant` CLI profile. Managed Agents resources in Anthropic's beta Terraform provider (`anthropics/anthropic`) need such a credential on the Claude API. Activate the profile that `ant profile list` marked `*` before the admin login. If nothing was marked, or `admin` was, activate another workspace login. If no workspace login exists, create one with the login command.

```bash
ant profile activate <profile>
# only when there is no workspace login:
ant auth login --profile default
```